Customize in Claude Desktop was reorganized for third-party (3P) deployments in v18.57950.1, released on 2026-12-08. It changed to one page, named Plugins. That single page listed three kinds of items together: plugins, connectors and skills. A person looking for any of the three used the same page.